A new associate has the private-equity plugin from Anthropic's anthropics/financial-services repository installed and wants help planning the months after a deal closes. She wonders which words in her request will bring in the right workflow. The plugin's value-creation-plan skill, which structures post-acquisition plans around revenue, cost and operational levers, lists its trigger phrases in its description: "value creation plan", "100-day plan", "post-close plan", "EBITDA bridge", "operating plan" or "value creation levers". Any one of the six is a listed trigger. An EBITDA bridge is the year-by-year walk from current to target EBITDA. She could therefore write "Draft a 100-day plan for the company we just acquired" or "Build an EBITDA bridge for this portfolio company", and either request contains a phrase from the list.